Consider an agent in Claude Managed Agents (beta) that gathers text from documents and posts it to an outside service. That payload comes from whatever the agent is working with, so the body is the wider place for a vault secret to be exposed, and the service most likely reads its API key from a header anyway. The fix is to allow substitution of the real key in header values only. On a new `environment_variable` credential, pass `"injection_location": {"header": true}`; leaving `body` unstated at creation makes it default to `false`.